**Bedrock direct and AWS GovCloud (US)**

Bedrock direct, the connection path on which Claude's Office add-ins call Amazon Bedrock without intermediaries, has no support for AWS GovCloud (US) regions. An alternative is an LLM gateway operated by the organization itself, where requests from the add-in route through the gateway to the chosen provider. That alternative carries a caveat: Anthropic has not tested a gateway with Amazon Bedrock in GovCloud.